**I expected a separate risk detection subscription fee. Did I miss it?**

*We turned on risk detection for self-hosted Claude Managed Agents, and I've been hunting for a line item named after the feature. Am I searching in the wrong place?*

Look to the inference provider that your server is set up with, meaning the service that carries its model calls. Each risk detection review calls Claude Haiku 5.5 through that provider, and the provider bills you for the calls. So the charges to look for are Claude Haiku 5.5 usage from that provider. For the model's rates on the Claude API, see Model pricing. To get a sense of the amount, an administrator can open the **Risk detection** page, which shows the last completed check's cost.